Halfway through a long debugging conversation, a user of a developer-support bot asks it to look at her team's issue tracker. The bot lacks that connection. The maintainer's workaround has been to publish a new version of the whole agent, which is a heavy step for one conversation.

Claude Managed Agents (beta) allows a narrower change. An existing session's `agent.tools` and `agent.mcp_servers` can be updated mid-session without creating a new agent version. That covers the tool list, the MCP servers the agent connects to, permission policies, and per-tool web settings such as domain filters.

These updates are session-local and do not apply to the underlying agent, so the saved agent definition stays as it was. In Python, the call is `client.beta.sessions.update`, given the session ID and an `agent` object. The session has to be `idle` at that moment, with no workflow run open.